**Does removing someone cut off their model access immediately?**

*Offboarding a contractor today. I removed him from our organization in the Enterprise Admin Console, so his Claude Desktop is dead now, yes?*

Not necessarily. Removal makes Anthropic revoke his Claude Desktop sign-in to your organization, but an app that's already running isn't interrupted. His access to your inference provider, the service that Claude Desktop 3P sends model requests to, also stays in place, because removing a user doesn't end it.

To stop model requests from an app he still has open, take a second step: end his access at your inference provider or at your identity provider as well.